**Questions and answers about the ToolUniverse plugin**

**Where does the connector in ToolUniverse run?**
It runs on the user's computer. The plugin's page in the Claude marketplace has a part headed "What's included," and the item shown there is a connector with the label "Runs on your computer." The same entry shows the text "Github.com."

**Has Anthropic checked who the developer is?**
Yes. Next to the words "Developer tier," the ToolUniverse page shows "Verified." According to the marketplace, a plugin with that tier comes from a developer whose identity Anthropic has verified.

**What exactly does "Verified" refer to?**
The explanation attached to the tier speaks of the developer's identity. For ToolUniverse, the Verified tier means that Anthropic has confirmed the identity of the developer offering the plugin.

**How does the listing describe the plugin?**
It uses a single tagline, "Democratizing AI scientists with ToolUniverse," which appears beneath the name at the top of the page.

**What kind of item is ToolUniverse, and where is it listed?**
ToolUniverse is a plugin, and its listing is part of the Claude marketplace on claude.com. The address of the page is https://claude.com/marketplace/plugins/tooluniverse. Someone who opens it will find the name and tagline first, then the Verified developer tier, and then the included connector that runs on the user's computer.